Chatting with an AI has a limit: because the person steers each step, the time savings last only as long as the person is present. Handing over an entire workflow, and knowing whether to trust what comes back, addresses that limit. A Claude Academy section on this topic leaves learners with a weekly-reporting agent for their field and a tested skill that performs part of their work. It is called "Learn to work agentically" and belongs to AI Fluency for Scientists (beta).